**Worked Example: Mapping a Competitor Question to Rhizome AI's Datasets**

The Claude Marketplace listing for Rhizome AI says that customers use the plugin for four purposes: building regulatory strategies, understanding clinical expectations, keeping an eye on competitive intelligence, and writing and reviewing health-authority-facing documents. This example takes the competitive intelligence use and matches an analyst's questions about a rival's biologic to the datasets that Rhizome lists.

*What has the FDA approved, and with what label?* Rhizome's FDA datasets cover drug, biologic and device approvals through Drugs@FDA, the Purple Book, the Orange Book, 510(k)/De Novo and PMA. They also hold DailyMed labels and orphan designations.

*What other FDA records could mention the product?* The same group includes advisory committees, CRLs, warning and untitled letters, 483s and inspections, recalls and clinical trials.

*Which rules and standards apply?* FDA guidance, including product-specific guidance, is covered with the CFR and the Federal Register. International standards come from ICH, IMDRF, PIC/S, ISO and GHWP.

*How is the product covered and priced in the US?* The US market access data offers CMS coverage decisions, HCPCS codes and Part B drug pricing.

*What is happening around the company?* Under the heading of competitive context, Rhizome lists SEC filings, patents and PTAB decisions, PubMed, and RAPS/DIA news.